**Symptom lookup: Safety Cases aren't reaching our bucket**

Use this entry when a workspace under Enterprise Frontier Safeguards (EFS, in beta) isn't delivering Safety Cases, the records your team reviews, to your storage.

**Cause 1: no bucket is selected.** Open the workspace's **Enterprise Frontier Safeguards** card and check **Safety Case and Transcript storage**. The value **Not copied to your storage** tells you that Anthropic isn't copying Safety Cases or Transcripts (readable copies of prompts and responses) to your storage. On Claude Platform this is a permitted state, because the setting is optional, but your team then gets Safety Cases only if your organization has access to the Safety Cases API. On Claude Platform on AWS and on Claude Models on Google Cloud (Anthropic managed), EFS requires the setting.

**Cause 2: you're looking in the wrong bucket.** Safety Cases don't have a destination of their own. They share one bucket with Transcripts, and you can't select one without the other, so look wherever Transcripts are sent.

**Cause 3: Anthropic can't write to the bucket.** While that lasts, you receive neither Transcripts nor Safety Cases there. EFS treats a failed write of Safety Correspondence (Safety Cases, Safety Notices, and your Safety Case Responses) the same way as a failed write of Transcripts. Working API traffic doesn't rule this cause out: on Claude Platform and Claude Platform on AWS, requests aren't blocked when only this storage fails.

**Related fact.** Your team and Anthropic can both read Safety Correspondence. Wherever Safety Cases are delivered, Anthropic also maintains a record of it that authorized Anthropic personnel can read, with no prompts or responses in it.